**Streaming methods and caller details for mod nouns**

A noun is something a mod (plugin code extending Claude Code) provides for mods to call. Claude Code 2.1.333 (November 30, 2026) added streaming methods to nouns. Such a method is written as `async function*`, and a second parameter with no default is handed `{ signal }`. The release also added `agentId` and `tool_use_id` to `next.origin` on a noun's events, so a hook can tell which subagent or tool call asked.